**Adding and editing Zoom Phone audio items**

To add an audio item for text-to-speech conversion in Zoom Phone, send `POST /phone/users/{userId}/audios`, whose operation ID is `AddAnAudio`. The similarly named `AddAudioItem` is a different operation, `POST /phone/users/{userId}/audios/batch`, which adds audio items. A user's items are listed with `GET /phone/users/{userId}/audios`. For a single item, the path drops the user: GET, PATCH or DELETE on `/phone/audios/{audioId}` reads, updates or deletes it. These 6 operations form the Audio Library tag of the Zoom Phone API.